Keeping the privacy of zero data retention while also having safeguards for detecting misuse is the combination that Anthropic said, in its September 1, 2026 Claude changelog entry, an upcoming offering for eligible customers will deliver when it is ready. That offering is Enterprise Frontier Safeguards, which Anthropic refers to as EFS.